**Is any step destructive when adding the egress gateway to self-hosted Claude Managed Agents on Kubernetes?**

One is, if the environment has run sessions (skip it otherwise). Existing sandboxes can't start their workers after the change, so all of them must go, and deleting them permanently erases the `/workspace` files of every session, finished ones included. Copy what you need first, then run:

```bash
kubectl -n cma scale deployment cma-dispatcher --replicas=0
kubectl -n cma delete sandboxwarmpools --all
kubectl -n cma delete sandboxclaims --all
```

Google Kubernetes Engine also needs `kubectl -n cma delete sandboxes --all`. Keep repeating `kubectl -n cma get sandboxes,pods,pvc` until nothing shows up. The later `helm upgrade` that turns on the sandboxes' side restarts the dispatcher.